Does a feature disappear when its data falls outside an organization's own key? On Claude Enterprise, the features listed as storing data under Anthropic's key remain usable, with the retired standalone Claude Design app as the single exception. An organization that prefers not to use them can turn off some, though not necessarily all, in **Settings**. This is how Claude Enterprise treats those features once customer-managed encryption keys (CMEK) are in place.